**Finding what is firing right now in Grafana**

Current alert state comes from Grafana's Prometheus-compatible API, which is read-only. For a plain list of active alert instances, the call is `GET /api/prometheus/grafana/api/v1/alerts`. For rules arranged by group, showing whether each is `firing`, `pending` or `inactive` plus `health`, `lastEvaluation` and per-instance `alerts[]`, the call is `GET /api/prometheus/grafana/api/v1/rules`, with parameters `dashboard_uid`, `panel_id`, `rule_name` and `state` (which may repeat). To query an external Alertmanager or Prometheus, a datasource UID goes where `grafana` stands. The grafana-api skill of Anthropic's `grafana` plugin documents both routes.